Why would a reasoning panel stay blank when an application calls Fable 5.1 or Opus 4.7 through the Claude API with adaptive thinking? On those models the API returns no thinking text unless the request asks for it. The same applies to later Opus models, to Sonnet 5 and later, to Fable 5 and 5.2, and to Mythos 5, 5.1 and 5.2. The setting responsible is the `display` field of the `thinking` parameter, which defaults to omitted there. Adding `"display": "summarized"` next to `"type": "adaptive"` requests a summary of the thinking.